**Can any search result be cached, even a short snippet?**

*We reuse a one-paragraph glossary and a long style guide across many Claude API calls. Does marking both as cacheable just work?*

The marking is simple, but prompt caching's own rules still apply, including minimum cacheable lengths, so check those requirements before counting on savings from short content.

To cache a `search_result` block for reuse across requests, give it a `cache_control` field at the same level as `citations`:

```json
{
  "type": "search_result",
  "source": "https://docs.company.com/style",
  "title": "Style Guide",
  "content": [{ "type": "text", "text": "..." }],
  "citations": { "enabled": true },
  "cache_control": { "type": "ephemeral" }
}
```

Both fields sit together on one block, so the result stays citable while cached. When the caching requirements are met, repeated requests cost less and have lower latency.